The `endpoint_url` argument of `anthropic_beta_telemetry_destination`, the Anthropic Terraform provider's resource for an OpenTelemetry destination, may include a path prefix such as `/otlp`:

```terraform
endpoint_url = "https://gateway.example.com/otlp"
```

It should not include the per-signal path `/v1/traces`, because the API appends that path on delivery. When the collector takes traces on some other path, the configuration should also set `traces.endpoint_url`. The hostname above is only an example.